**Q: Which headers for the Zoom plugin's `ScreenShareManager` sample?**

The `ScreenShareManager` example for the Zoom Video SDK on Windows, found in the partner-built Zoom plugin in Anthropic's knowledge-work-plugins repository, opens like this:

```cpp
#include <windows.h>
#include <map>
#include "zoom_video_sdk_api.h"
#include "zoom_video_sdk_interface.h"
#include "zoom_video_sdk_delegate_interface.h"

USING_ZOOM_VIDEO_SDK_NAMESPACE
```

Three of those headers belong to the Zoom Video SDK: `zoom_video_sdk_api.h`, `zoom_video_sdk_interface.h` and `zoom_video_sdk_delegate_interface.h`. The example also includes `windows.h`, and it goes on to work with an `HWND` share window. After the includes comes the `USING_ZOOM_VIDEO_SDK_NAMESPACE` macro, placed on its own line before the `ScreenShareManager` class is declared.